`client.files.upload` with `expires_in_seconds=86400` creates a Claude Files API file that expires 86,400 seconds after upload, and the returned object reports the moment in `expires_at`:

```python
temporary = client.files.upload(file=Path("report.pdf"), expires_in_seconds=86400)
print(temporary.expires_at)
```

This uses the Anthropic Python SDK 0.124.0 or later with no beta header, where `expires_at` is always returned (as `None` if no expiry was set). Requests that still send the `files-api-2025-04-14` header receive `expires_at` only for files that have an expiry. The expiry can't be changed after upload.